`--format yaml` is how you get a live `stream` command of the Anthropic CLI (`ant`) to show its events as they arrive. The condition is that `-r` (`--raw-output`, the flag that prints strings without quotes) is not on the command line. This setting is for watching a stream; a script that parses stream output should use `jsonl`, since the YAML form of streams changes in `ant` 2.17.0.

```
ant <resource>[:<subresource>] stream [flags] --format yaml
```